**Editing a vault with AWS credentials**

Omar's team reaches Claude through its AWS account. He has found a command for renaming an agent credential store, but it uses an Anthropic API key, and he has an AWS access key, a secret and a session token.

On Claude Platform on AWS, a vault (the Managed Agents beta object that stores credentials for agents during sessions) is updated at a regional AWS address. The curl example signs with SigV4 and adds a session token and a workspace ID:

```bash
curl https://aws-external-anthropic.$AWS_REGION.api.aws/v1/vaults/$VAULT_ID \
    -H 'Content-Type: application/json' \
    -H 'anthropic-version: 2026-10-21' \
    -H 'anthropic-beta: managed-agents-2026-04-01' \
    --aws-sigv4 "aws:amz:$AWS_REGION:aws-external-anthropic" \
    --user "$AWS_ACCESS_KEY_ID:$AWS_SECRET_ACCESS_KEY" \
    -H "x-amz-security-token: $AWS_SESSION_TOKEN" \
    -H "anthropic-workspace-id: $ANTHROPIC_AWS_WORKSPACE_ID" \
    -d '{
          "display_name": "Example vault",
          "metadata": {
            "environment": "production"
          }
        }'
```

Omar sets the region, his AWS credentials, the workspace ID and `VAULT_ID`. The JSON body has the same shape as on the direct Claude API.